A script that treats HTTP 200 as proof of a working KMS key can draw the wrong conclusion. A 200 response may carry the body `{"error": "error", "status": "failure", "type": "external_key_validation"}`, which describes a roundtrip that failed or timed out. With the Claude API's Validate External Key endpoint (beta organization API), the outcome of the KMS roundtrip is given by `status` in the response body.